**What Claude does in a sales week**

A salesperson gets limited time with customers, and much of the remaining week goes to preparation, follow-up and reporting. The information for that work sits in three places: the calendar, email and the CRM. Claude can connect to all three and prepare the work, and it can name the email thread or CRM record behind each point, so the salesperson can trace a statement to where it came from.

After Claude has access to these sales tools, it can turn CRM data into finished material. Typical outputs are a territory review, an account plan and a one-pager for a customer.

These decks and documents can be completed with colleagues. A manager can edit a slide directly, and so can a sales engineer. Either one can instead leave a comment that asks Claude to make the change.

Recurring preparation can be handled ahead of time. A brief for each call or a weekly pipeline summary can be saved as a skill, which is a stored set of instructions for one task, or it can be run on a schedule so that the result is waiting before the day starts. Scheduled tasks carry their own approval mode, and a new one may be set to act without asking, so open each one after creating it and check the mode.